Who removes the tool inputs and outputs stored on your own servers? You do: with a self-hosted sandbox in Claude Managed Agents (beta), those copies are yours to keep or delete. A fixed window governs a different item. For 30 days following a sandbox's creation, Managed Agents keeps what is called sandbox state. Session history follows another rule and stays until you delete the session.